# One error you will see and three mistakes you may not: Claude Haiku 5.5

When Messages API code is pointed at Claude Haiku 5.5, some leftovers from earlier Haiku models announce themselves and others sit in application logic that the API never inspects.

**The visible one: a thinking budget.** This setting worked on Claude Haiku 4.5 and returns a 400 error on Claude Haiku 5.5:

```json
{ "thinking": { "type": "enabled", "budget_tokens": 8000 } }
```

The replacement is adaptive thinking:

```json
{ "thinking": { "type": "adaptive" } }
```

Deleting the parameter does not avoid thinking, because Claude Haiku 5.5 uses adaptive thinking whenever `thinking` is absent.

**Reading by position.** A response is made of content blocks, and each one has a `type`. A parser that grabs the first block and treats it as the answer rests on an assumption that code for Claude Haiku 5.5 should drop. Choose blocks by their `type` value.

**Rescaling with the wrong limits.** Code that converts point or bounding-box coordinates depends on two image limits, one for the long edge and one for visual tokens. It must use the limits that belong to Claude Haiku 5.5, which downscales images above 2,576 pixels on the long edge or 4,784 visual tokens. Claude Haiku 4.5's figures were 1,568 pixels and 1,568 visual tokens. Other limits can yield wrong coordinates while no error comes back.

**Comparing tool strings exactly.** This item applies only to code coming from Claude Haiku 3.5 or earlier. If it tests a tool call's string parameter for exact equality, it should also accept a value that has trailing newlines.